**Collecting values or sending the user to a browser**

A Model Context Protocol (MCP) server that needs input from a Claude Code user has two options. When it needs values, say a due date and a project name, it defines fields that Claude Code presents in a dialog for the user to complete and submit, which is form mode. When the step ends somewhere other than the terminal, as sign-in does, Claude Code asks the user whether to open a link in the browser, which is URL mode. Both are modes of MCP elicitation.